In Claude Managed Agents, `user.custom_tool_result` is the event that a client sends to hand a custom tool's output back to a session. A custom tool is one that your own code runs. The event has a `custom_tool_use_id` field that identifies the call and a `content` array of blocks that holds the output. The TypeScript SDK sends it through the beta namespace:

```typescript
await client.beta.sessions.events.send(session.id, {
  events: [
    {
      type: "user.custom_tool_result",
      custom_tool_use_id: "sevt_abc123",
      content: [{ type: "text", text: "All 42 tests passed." }],
    },
  ],
});
```